**A runnable companion to the cost and intelligence guide**

The Claude API cost optimization cookbook takes the form of a notebook that a developer can run. Its material comes from Anthropic's guide "Optimizing for cost and intelligence", whose levers are the controls that change what a workload costs. The notebook brings them in one at a time, on a working agent, and does not switch them all on together. Find it at platform.claude.com/cookbook/cost-optimization-cost-optimization.